**Session deletion and output files**

Session deletion on a self-hosted Claude Managed Agents server also removes the session's outputs, the files that the agent wrote under `/mnt/session/outputs`. Idle status is no proof that those files are stored, since a session can go idle first. The preview event `session.files_synced` marks the end of copying for a turn. If a client's wait for that event ran to its time limit, copying may still be under way, so the client should confirm that it holds every file before it deletes the session.